Users of a Claude API gateway may find that they can't select `"drop_block"`, an option for conversations whose thinking fails the prefix check on models with preserved thinking. A gateway that lets only known fields through causes this when its allowlist is missing entries. The operator needs to permit the field `thinking.block_binding` and, within the `anthropic-beta` header, the beta named `thinking-binding-controls-2026-08-01`.